# Worked Example: Accounting for GovTribe's 24 Tools

**Problem.** GovTribe is a Claude marketplace integration for searching U.S. government procurement and spending data, and its listing provides 24 tools. Show how that total breaks down.

**Step 1.** Set aside Documentation, the one tool without the `Search_` prefix. That leaves 23 search tools.

**Step 2.** Count the federal contract tools: `Search_Federal_Contract_Opportunities`, `Search_Federal_Contract_Awards`, `Search_Federal_Contract_IDVs`, `Search_Federal_Contract_Sub_Awards` and `Search_Federal_Contract_Vehicles`. Subtracting these five leaves 18.

**Step 3.** Remove the state and local tools, which are `Search_State_And_Local_Contract_Opportunities`, `Search_State_And_Local_Contract_Awards`, `Search_State_And_Local_Contract_IDVs` and `Search_State_And_Local_Contract_Vehicles`. With these four gone, 14 remain.

**Step 4.** GovTribe's federal grant tools number four, which brings the remainder to 10.

**Step 5.** Four more tools reach beyond contracts and grants. Three begin with `Search_Federal_`, namely `Search_Federal_Forecasts`, `Search_Federal_Transactions` and `Search_Federal_Agencies`, and the fourth is `Search_Major_Defense_Programs`. Six tools are left.

**Step 6.** The final six consist of one tool each for vendors, contacts, government files and government-related news articles, plus two tools for category codes.

**Check.** The groups add up as 1 + 5 + 4 + 4 + 4 + 6 = 24. Twelve of the tools start with `Search_Federal_`: five for contracts, four for grants, and three for forecasts, transactions and agencies. That prefix accounts for exactly half of GovTribe's tool list.